"SSH sessions can't use your model provider settings" is a Claude Desktop card about inference credentials, since Claude Code on the host of an SSH remote session needs one that works there. The details name one of two causes. If the credential kind is refused, switch to a kind that works on a remote host, and for an Amazon Bedrock named profile, check its requirements. If the inference endpoint is on the device itself, point the app at an endpoint that the host can reach.